**Capitec: screening code commits with Claude**

Capitec, one of South Africa's largest banks by client volume, uses Claude as the first reviewer of its engineers' code. According to Anthropic's customer story on the bank, Claude screens every code commit before a human reviews it and sends at least half back for falling short of Capitec's standards. The story gives the reason as volume: commits and pull requests, the proposed code changes that engineers submit for review, have grown roughly tenfold at the bank.